The dcf-model skill in Anthropic's anthropics/financial-services repository makes three font colors from the `xlsx` skill mandatory in its discounted cash flow (DCF) workbooks. Blue text (RGB 0,0,255) marks all hardcoded inputs, including stock price, shares, historical data and assumptions. Black text (RGB 0,0,0) marks all formulas and calculations. Green text (RGB 0,128,0) marks links to other sheets. The skill sums up its two color layers this way: "Font color tells you WHAT it is (input/formula/link). Fill color tells you WHERE you are (header/data/output)."